Running on AWS does not by itself settle which string identifies Claude Sonnet 4.6, because the two AWS offerings differ. Claude Platform on AWS accepts the plain ID shared with the Claude API and every other platform but one. The prefixed ID is reserved for InvokeModel and Converse calls on the `bedrock-runtime` endpoint, which is Amazon Bedrock.

```
Claude Platform on AWS:  claude-sonnet-4-6
Amazon Bedrock:          global.anthropic.claude-sonnet-4-6
```